**Q: Reading the commerce-agents telecom backend, it looks like a plan's `stock` field is really its count of active lines. Have I got that right?**

A: You have. In Anthropic's anthropics/commerce-agents repository, the telecom example's `api/mock_merchant.py` defines `MockTelecomMerchant`, the `MerchantBackend` that sits over the same `MockTelecom` object used as the storefront backend. There, a plan's `stock` is its active lines. Both `stage_price_update` and `stage_promotion` put that figure in `guardrail_notes`. Trying to restock a plan raises `ChangeNotApplicable`. Changes that are applied on the merchant side write back to the storefront, so the ACME Mobile portal and storefront stay on one catalog.